The backend of a karaoke-lyrics helper was written in another vendor's request format. Its developer hopes to swap only the base URL to reach Claude through AWS, and then to switch on a speed setting that a colleague mentioned.

Neither step works on Claude Platform on AWS, the Anthropic-operated service billed through AWS Marketplace. OpenAI-compatible API endpoints are currently unavailable there, and so is fast mode. The calls have to be rewritten for the Claude API, here in Python with Claude Sonnet 4.6:

```python
from anthropic import AnthropicAWS

client = AnthropicAWS()
message = client.messages.create(
    model="claude-sonnet-4-6",
    max_tokens=1024,
    messages=[{"role": "user", "content": "Suggest a rhyme for 'midnight'."}],
)
print(message)
```

The client reads `AWS_REGION` and `ANTHROPIC_AWS_WORKSPACE_ID` from the environment. For responsiveness, the platform does offer SSE streaming, which delivers responses in real time, and prompt caching, which reduces latency and cost.